Marta, a platform engineer, is asked to connect the team's alerting system to Claude Code. Her first sketch puts the connector on a cloud server, and she is unsure how that server would reach a developer's session.

A Claude Code channel works differently from her sketch. The channel is an MCP server that runs on the same machine as Claude Code. Claude Code launches it as a subprocess, and the two talk over stdio, meaning standard input and output. The channel server is the bridge: external systems reach it on one side, and the Claude Code session is on the other.

Marta therefore writes a local program for Claude Code to start, and puts the alerting integration inside it. Channels are in research preview, and her organization must explicitly enable them if it is on Team or Enterprise.